The logging layer of a real-estate listing writer files a response under "troubleshooting" whenever the JSON contains a key named `diagnostics`. One morning the troubleshooting folder holds every single response, although only a few requests asked for cache data.

The presence test no longer separates the two cases. Cache diagnostics on the Claude API is opted into by sending a `diagnostics` object on the request. As of September 23, 2026, responses from `POST /v1/messages` began always carrying the `diagnostics` field, with this value when the request had no such object:

```json
"diagnostics": null
```

The change arrived in two steps. On September 18, 2026, it first applied to requests sending the `cache-diagnosis-2026-04-07` beta header, whose responses had previously omitted the field in that case. The fix for the logger is to file a response only when `diagnostics` is not `null`.